# Side by side: one quiz question, asked with a prefill and with a system prompt

Both Messages API requests compared here send the same `user` message: "What is Latin for ant? (A) Apoidea, (B) Rhopalocera, (C) Formicidae". The first adds a prefill, an `assistant` message written by the developer and placed last for Claude to continue:

```python
{"role": "assistant", "content": "The answer is ("}
```

The second has no `assistant` message and passes this Python SDK argument instead:

```python
system="Answer with only the letter of the correct option. Work it out in your thinking first. The reply is plain text with no Markdown and holds nothing but the answer."
```

| | Prefill | System prompt |
| --- | --- | --- |
| Model | `claude-opus-4-5-20251101` | `claude-opus-5-6` |
| `max_tokens` | `1` | `1024` |
| Returned `text` | `C` | `C` |
| `stop_reason` | `max_tokens` | `end_turn` |
| Output tokens | 1 | 31 |

On Claude Opus 4.5 (deprecated on Anthropic-operated platforms), the prefill breaks off where the letter belongs, and a one-token limit is enough only because the answer is a single letter. The response carries just the continuation, so displaying `The answer is (C` means joining the prefill and `text` in the application.

`claude-opus-5-6` rejects a prefill with a 400 error. Its system prompt sends the reasoning into thinking, which keeps explanation out of the visible reply. That thinking is billed as output, hence 31 tokens, even though the `thinking` field is empty when no summary is requested. A lower effort level uses fewer tokens.

The two approaches also differ in certainty. A system prompt can describe a format or ask for a direct answer without preamble, but unlike a prefill it doesn't guarantee the opening, so code must verify the text.